Flashcard scheduling in a language-learning app needs better test coverage. The developer wants a helper agent that creates test files and executes the test command, and she sees no reason for it to search or fetch web pages.

With Claude Managed Agents (beta), she keeps the toolset `agent_toolset_20260401` on by default and switches off just the two web tools. `default_config` sets the toolset-wide state, and `configs` holds the exceptions by tool name. In the Python SDK:

```python
test_writer = client.beta.agents.create(
    name="Test writer",
    description="Writes and runs tests. Give it the module path, the behavior to pin down, and the test command.",
    model="claude-sonnet-5-6",
    system="Write focused tests, run them with the command you are given, and report pass/fail.",
    tools=[{"type": "agent_toolset_20260401",
            "default_config": {"enabled": True, "permission_policy": {"type": "auto"}},
            "configs": [{"name": n, "enabled": False} for n in ("web_fetch", "web_search")]}],
)
```

This agent can write files and run commands, and it has neither `web_fetch` nor `web_search`. A read-only agent uses the reverse pattern: the default is off and only `read`, `glob` and `grep` are enabled.